Developers who want a guarantee of schema validation on both tool names and tool inputs can request it on a custom tool in the Claude beta Messages API (POST `/v1/messages`). The guarantee comes from one optional true-or-false field added to the tool's definition next to `name` and `input_schema`. Setting `strict: true` enables it.

```json
{
  "name": "lookup_order",
  "input_schema": {
    "type": "object",
    "properties": {"order_id": {"type": "string"}},
    "required": ["order_id"]
  },
  "strict": true
}
```